Anthropic's client SDKs are language libraries for calling Claude models on Claude Platform. They come with streaming, retries and error handling built in. SDKs are available for Python, TypeScript, C#, Go, Java, PHP and Ruby. A Rust SDK exists as well, and it carries a beta label that the other seven do not.